# A network review conversation about a Claude Enterprise MCP tunnel

An engineer and a network administrator go through a planned Docker Compose deployment of an MCP tunnel.

**Administrator:** Our outbound traffic uses a forward proxy that asks for credentials. How will the stack sign in?

**Engineer:** The preferred approach is a rule on your side that lets the tunnel stack through without credentials.

**Administrator:** Do you need an exclusion list for the internal MCP servers?

**Engineer:** No. The forward proxy carries only the connections to Anthropic, so `NO_PROXY` isn't needed.

**Administrator:** Where does the address go?

**Engineer:** I add an `HTTPS_PROXY` line in `docker-compose.yaml`. The `tunnel-client` service has an `environment` key for `TUNNEL_ID`, and I extend it. The `setup` service has none, so I create the key. A team that deleted `setup` to use its own server certificate skips that part, and a network without a forward proxy skips all of it.

**Administrator:** Could you publish a port on `mcp-proxy` so that I can probe it?

**Engineer:** I can't. That service is the stack's own proxy in front of our MCP servers, and it doesn't authenticate callers. Anything that reaches it reaches those servers. The file has no `ports` entries, no other container joins the network that Compose creates, and we limit who runs processes on the host.

**Administrator:** Then is the configuration ready as Anthropic supplies it?

**Engineer:** It's a reference deployment. Adapting `.env`, `docker-compose.yaml` and the `config` and `data` directories to our security requirements is our responsibility. I'll build the first host from these files and use the add-a-host procedure for the rest.